Tomás runs the office for a two-chair dental practice. One $180 charge puzzles him: who was paid, what was it filed under, and did anyone save the receipt?

Four fields in the QuickBooks transaction register, the line-item list for the month, answer those questions, according to the QuickBooks reference of the month-end-prep skill in Anthropic's small-business plugin. `EntityRef.name` holds the vendor or customer name, which tells Tomás who received the money. `AccountRef.name` is the GL (general ledger) account category, which shows where the charge was filed. `Memo` is a free-text description, so any note typed about the purchase appears there. `AttachmentCount` settles the receipt question: a value greater than 0 means that a receipt is attached in QuickBooks. If the $180 row shows an `AttachmentCount` of 1, the receipt is already there.